**The `paths` array in `image_dimensions_too_large` error details**

`paths` is an array of strings in the Claude Messages API's `image_dimensions_too_large` error details. It gives the position of every image that is over the size limit, listed in the order the images were sent. Nested blocks are included. A position looks like `messages.0.content.1`, or like `messages.0.content.1.content.0` when the image sits in a `tool_result` block.

```json
{ "paths": ["messages.0.content.1"] }
```